Claude Managed Agents (`/v1/agents`, `/v1/sessions`, `/v1/environments`) is not eligible for HIPAA readiness. It is also not eligible for zero data retention (ZDR), except for self-hosted Managed Agents under Legacy ZDR. This applies to all Managed Agents sub-features. Sessions are stateful resources, and their transcripts persist until you delete them. Under Enterprise Frontier Safeguards ZDR (EFS ZDR, in beta) or with Anthropic Human Review off, Anthropic's Claude Managed Agents service runs sessions only in some workspaces.